# Worked Example: Following the Origin of the Claude Office Add-in

Consider an administrator using Anthropic's `claude-for-msft-365-install` plugin to roll out the Claude Office add-in to a Mac user in Excel.

**Pilot to production.** The pilot manifest and the production manifest carry different `<Id>` values, and both set their `<SourceLocation>` to `https://pivot.claude.ai`. The user's chats appear under both. A manifest holds only an `<Id>`, a `<Version>` and a `<SourceLocation>` URL, with no data inside it. Office hands the URL to an embedded browser, WKWebView on this Mac (WebView2 on Windows), and that browser files IndexedDB storage under the page's origin, `scheme://host:port`, as Safari or Chrome would. The two manifests share one origin and so share one store; the ID is not part of the storage path.

**A new host and port.** Next the add-in is served from `addins.contoso.com` on port 8443. The history now looks empty. A new host, a different port or a move from `https` to `http` each produces a new origin, which gets a fresh, empty bucket. The earlier bucket still exists, but nothing reads it. This differs from a rebuilt machine or wiped browser profile, where the data is gone and Anthropic cannot restore it.

**Reading the export.** Running `scripts/export-addin-data.sh` with an output folder makes the split visible. macOS exports are grouped by app first, because each Office app has its own sandbox and history, so there is an `Excel` folder. Inside it, `pivot.claude.ai` holds `claude-chat-history`, `claude-local-skills`, `claude-mcp-gateways`, `claude-memory` and a per-origin `local-storage`. Beside it sits `addins.contoso.com_8443`, with the non-default port kept in the name because it marks a separate origin and store.